"Read the README for that logging library and tell me how to set it up," an engineer tells the team's onboarding bot, without any link. The bot's developer gave it only Claude's web fetch tool, the Messages API server tool that retrieves webpages and PDFs.

The missing piece is the web search tool. Claude can fetch only URLs that have already appeared in the conversation, and URLs that exist only in its own output don't qualify. When a user names a specific resource without a URL, such as a particular article, README, pricing page or documentation section, a model like `claude-opus-5-6` fetches it if web search is also enabled. Search locates the resource first, and the URL from those search results is then eligible for fetching.

The fix is to list the web search tool in the request's `tools` array alongside `{"type": "web_fetch_20250910", "name": "web_fetch"}`.